Claude Cowork tasks started on a computer before October 6, 2026 stayed on that computer for Pro, Max, and Ultra users, even though new tasks ran in the cloud from that date. Users could keep working on these earlier tasks until they were done. Each one showed a banner saying that it runs only on this computer. Scheduled tasks were handled differently: those created on the computer moved to the cloud automatically.